The `policy-drafting` skill in the employment-legal plugin of Anthropic's anthropics/claude-for-legal repository labels its output "Draft, not a policy in effect." Before rollout, a licensed attorney, solicitor, barrister or other authorised legal professional in the user's jurisdiction has to review it, edit as needed and take professional responsibility. The skill's reasons are that in several states a published handbook policy can bind the company as a contractual promise, and that wage, leave and accommodation policies are routinely read against the employer.